Two engineers at a ferry operator refresh the same timetable-service password for Claude's Slack assistant, one with a script and one in the browser. Their history tool shows the two refreshes as different kinds of change.

Both entries are correct. In Claude Tag, the Activity Feed event for a replaced secret depends on where the replacement happened. A request to the Claude Tag API (beta, Claude Enterprise organizations only) records `ccr_agent_proxy_credential_updated`, and the credential keeps its `id`. A person entering the secret in claude.ai records `ccr_agent_proxy_credential_rotated`, and the credential gets a new `id`.

The history tool should watch both events. On the rotated event, it reads the old ID from `previous_credential_id` and the new one from `credential_id`. The feed records changes only while the Compliance API is on for the organization.